At `/v1/messages/count_tokens`, the endpoint that counts tokens on the Claude API, `billing_policy` is a field that passes through without doing anything. The field belongs to Linked billing, a beta feature of Claude Platform OAuth that lets a customer's own Claude organization pay for usage in your product. The endpoint accepts it on one condition: the request has the `user-profiles-billing-2026-10-01` beta header. Once that condition is met, the endpoint ignores the field.